The MyGeotab MCP plugin, which brings live fleet data from MyGeotab into Claude, has two tools named for media: `DownloadMediaFile` and `GetMediaUrl`. Both appear in the list of 24 tools on the plugin's page in the Claude marketplace on claude.com, where tools are shown by name with no further description.